**Needing `eu`, `jp` or `au` with a 5.5 or 5.6 model**

An application that routes Amazon Bedrock requests with `eu`, `jp` or `au` has to look at version numbers. Anthropic lists only `global` and `us` for Claude Opus 5.6 (`anthropic.claude-opus-5-6`) and Claude Sonnet 5.6 (`anthropic.claude-sonnet-5-6`), although AWS's model cards can show prefixes added later. All five routing prefixes are listed one version back, so an ID like `au.anthropic.claude-sonnet-5-5` is available. The models with that full set are Claude Opus 5.5 (`anthropic.claude-opus-5-5`) and Claude Sonnet 5.5 (`anthropic.claude-sonnet-5-5`).